**`allowedMcpServers` and `deniedMcpServers` in Claude Desktop**

`allowedMcpServers` and `deniedMcpServers` are managed Claude Code settings that can refuse an MCP (Model Context Protocol) server. Claude Desktop v6.6395.0 (2026-11-17) widened their reach for local MCP servers added under Settings > Developer: the settings began to apply in Chat and Cowork too, where before they applied only in Code. A server that they refuse stops after the update, and a notice says so.